**Domain objects are the wrong source for replayed messages**

Replayed `thinking` blocks on the Claude API stay valid only if the conversation before them is unchanged. Converting history into the app's classes and back can shift small details: a number formatted differently, a key coerced, text trimmed by `.strip()`, interior whitespace altered during JSON re-encoding or a `from_dict`/`to_dict` pass. Store the wire JSON and send that back. An app that rebuilds messages lossily sees a long list of `changed at char N` lines from `prefix_diff.py`, and a diagnosis of `reserialized` with kind `blocks_modified`.